**`/host/outputs` in the example spawn script**

`/host/outputs` stands for any host directory that you pick in the spawn-script setup of Claude Managed Agents (beta), where a script launches one self-hosted sandbox per session. The example creates a subdirectory named after the session ID and mounts it at `/workspace` with the `docker run` flag `-v "/host/outputs/$ANTHROPIC_SESSION_ID":/workspace`. The session's deliverables can then be retrieved after the sandbox exits. The downloaded `skills/` tree and any intermediate files end up there too.

```bash
mkdir -p "/host/outputs/$ANTHROPIC_SESSION_ID"
```